# Credential inventory for an openshell-policy deployment

In the `openshell-policy` architecture from anthropics/claude-quickstarts, what is protected is where a Claude Managed Agents session's tools can send and fetch data over the network. Tracing each credential shows who can affect that.

| Credential | Where it sits | Use |
|---|---|---|
| Operator's API credential | Operator side | Clients call the Claude Managed Agents API |
| Signature on `ceiling.yaml` | Made by the policy owner | Fixes what each kind of agent may ever reach |
| Environment key | Sandbox host | `start.sh` (`ant beta:worker poll`) claims work |
| Gateway client certificate | Sandbox host | Its holder can approve rules |
| Session token | `ant beta:worker run` in the sandbox, passed on stdin by `on-work.sh` | The session's own API routes only |

The host also runs `../openshell/on-work.sh` with `dispatcher/hook.sh`, the OpenShell gateway, `agentpolicy grow`, `agentpolicy collect-audit` and `openshell-prover`. Each session has one sandbox, holding the worker, a supervisor with an L7 proxy (Landlock, seccomp, OCSF events), and the agent's bash and file tools, whose proposals travel via `policy.local`.

The operator and the agentpolicy account are trusted with everything on the host short of widening a ceiling. OpenShell is trusted to enforce and log, and the Managed Agents API to report a session's agent truthfully.

The gateway certificate opens a time window. A rule that a person approves by hand with it stays live until `verify-sandbox` catches it at the session's next work item. A compromised agentpolicy account holds that certificate, so it can approve any rule on any sandbox until that sandbox's next `verify-sandbox`. It also writes the ledger, the environment map and `policy.yaml`. With `protect_signers` it can neither sign nor replace the signers file, so it cannot widen a ceiling.